**Does Anthropic have different help channels for AWS, Google Cloud, and Azure linking problems? We use all three.**

The same two contacts cover all of them. For more help linking an AWS account, a Google Cloud project, or an Azure subscription in Anthropic's Verification Portal, reach out to your Anthropic account team or to Anthropic support. Support is at https://support.claude.com/en/articles/9015913-how-to-get-support.

Whichever cloud is involved, send your organization's name, the ID of the account, and the exact message you got. Some errors name one contact specifically: if the portal verifies an Azure subscription and then says “This subscription couldn’t be linked”, contact your account team and give them the subscription ID.